**Design note: the document path and the question path in a RAG flow**

The RAG (Retrieval-Augmented Generation) implementation in the Claude Academy course "Claude with Amazon Bedrock" has two inputs, a document and a user's question. Its five steps, written in Python, bring them into a form in which they can be compared.

Steps 1 to 3 handle the document: the text is chunked by section, each chunk gets an embedding, and the embeddings go into a vector database. Step 4 handles the question by generating an embedding for it. In step 5 the two paths meet, as the vector database is searched and the relevant chunks are retrieved.

**Entry point for the document.** The report is not embedded as one piece. It is loaded and divided along its sections, which yields logical units that can each be processed independently:

```python
with open("./report.md", "r") as f:
    text = f.read()

chunks = chunk_by_section(text)
```

**Entry point for the question.** An embedding is a numerical vector representation of text, and the stored chunks are searched in that form. The question therefore has to be converted to the same embedding format so that it can be compared against them. The course uses `generate_embedding`, the same function that it applies to the chunks:

```python
user_embedding = generate_embedding("What did the software engineering dept do last year?")
```

The resulting `user_embedding` is the vector that step 5 sends to the database to find the most similar sections of the report.